**Every listed cause is ruled out, and AWS still says no**

A developer on a school-timetabling product has tried several times to connect the company's AWS account to Anthropic. He waited, retried, and checked each suggestion on the screen, and none of them describes his setup.

He is working in the Verification Portal, where cloud accounts are linked, and the message is "Couldn't verify access". For AWS, one more check remains once none of the portal's listed causes fits. He should ask his AWS admins whether a resource control policy stops principals outside the company's AWS organization from assuming roles.

His note to the admins can be short: "Linking our account in Anthropic's Verification Portal fails verification. Does a resource control policy prevent principals from outside our AWS organization from assuming roles?" This question comes after the one-minute wait, the **Try again** click, and the portal's own list of likely causes.